**Name reference: objects in the two namespaces of self-hosted Claude Managed Agents**

A Kubernetes install of self-hosted Claude Managed Agents uses many names that begin with `cma`. This reference sorts them by namespace.

**Namespace `cma-server`** belongs to the Helm chart of the same name. That chart applies the database schema and runs two servers behind a Service. You create three Secrets here before installing it:

| Secret | Entry | Origin of the value |
|---|---|---|
| `cma-server-db` | `PGPASSWORD` | The database password |
| `cma-server-keys` | `CMA_SERVER__API_KEY` | `openssl rand -hex 32` |
| `cma-server-keys` | `CMA_STORE__CREDENTIALS_ENCRYPTION_KEY` | `openssl rand -base64 32` |
| `cma-server-upstream` | `ANTHROPIC_API_KEY` | Your Claude API key |

**Namespace `cma`** is where the `cma-sandboxes` chart runs, so here the chart name and the namespace name differ. It holds a dispatcher and the sandbox pods. The dispatcher polls the server for work and assigns every session a sandbox pod of its own, and a worker in that pod runs the agent's shell and file tools. Two objects that you create here carry one certificate, whose common name is `cma-dispatcher.cma.svc`:

| Object | Kind | Content |
|---|---|---|
| `cma-dispatcher-tls` | TLS Secret | The certificate that the dispatcher serves, with its key |
| `cma-dispatcher-ca` | ConfigMap | The same certificate, stored as `ca.crt` |

The sandboxes trust this certificate. Once both objects exist, the local `tls.key` file is removed.

**Both namespaces** receive the same pair of labels right after creation: `pod-security.kubernetes.io/enforce=restricted` and `pod-security.kubernetes.io/enforce-version=latest`. Two easily confused entries are `CMA_SERVER__API_KEY`, a random value that you generate, and `ANTHROPIC_API_KEY`, the Claude API key that the server uses for model calls.